A firm's data security and its granular privacy settings stay intact when its Meridian data is accessed from Claude, according to the marketplace listing of the plugin that provides that access. The same listing describes queries over deal history, IC decisions, relationships, documents and reports. The plugin making this claim in the Claude marketplace is Meridian AI.